**Is there anything in the CoDesign plugin that explains how the engine handles things like text or export, in words and with how-to steps?**

The guide skill does that. In the CoDesign plugin from the Claude marketplace, guide looks up CE.SDK Node.js reference docs, guides and configuration pages. Its description says the material consists of prose explanations, recipes and concept docs for everything the engine can do. Topics that it names include text, fills, colors, export, video and templates, so both text handling and export fall within what the skill looks up.